The support team at Anthropic, reached through https://support.claude.com/, takes questions about Claude. The Discord community at https://www.anthropic.com/discord is the second place such questions can go. Either one is open to a developer integrating Claude into an application through Claude Platform or to a user who is trying Claude firsthand.